The Browser Toolset Quickstart in anthropics/claude-quickstarts reads several environment variables. `MODEL` sets the model to run. `CHROME_PATH` names a specific Chromium binary. `HEADLESS`, when set to `0`, lets the user watch the browser; Chromium then opens with two tabs, one being its own blank start-up tab and the other the tab that the driver, the code executing the model's browser calls, works in.